Over lunch, Owen's teammate thanks him for replying so quickly to her review comments. Owen didn't write them. He ran `/ship` in Claude Code that morning and moved on to reading a design proposal, and now commits and replies are appearing under his name.

What he's seeing is a watch: Claude's ongoing work on a pull request. A watch starts after the review that `/ship` runs, or right away when you type `/steward`. Claude uses your sign-ins while it works, and for that reason its pushes and comments show up as yours.

The watch runs in Owen's own Claude Code session, so the prompt of that session is where he manages it. In a terminal, typing `/tasks` while Claude is idle lists a running watch as a scheduled task whose name starts with `/steward --tend`. Typing `/ship stop` ends it.